Enterprise-managed authorization is set up in Claude with two actions by the organization. It connects its identity provider to Claude, and it chooses which Model Context Protocol (MCP) connectors to enable. Connectors are what give Claude context from the tools that teams already use. After that setup, an employee who logs in finds their connectors already there.